Finishing a session of remote camera control in a Zoom Meeting SDK app takes one explicit step: handing control back. After the app is done moving the participant's Pan-Tilt-Zoom camera, it releases that camera through the `IMeetingCameraHelper`, the per-user helper for remote camera control. The Zoom plugin's `video-advanced.md` guide lists this step under "Release Control", and the method that does it is `GiveUpControlRemoteCamera()`.

```cpp
cameraHelper->GiveUpControlRemoteCamera();
```